**A client ID with nowhere to go**

Ahmed, an administrator at an engineering consultancy, registered an app by hand with a vendor's login service and received a client ID. He can't find where to paste it when adding the vendor's MCP server to Claude for Word, which his firm runs through Amazon Bedrock.

No such place exists: `mcp_servers` has no field for a client ID registered in advance. Connector OAuth sign-in in the Claude for M365 add-ins on third-party platforms requires open registration. The authorization server's metadata must include a `registration_endpoint` that accepts dynamic client registration, as in RFC 7591, for a public client with no secret.

For a server in `mcp_servers` without open registration, Ahmed sets a static credential in `headers` instead:

```json
[{
  "url": "https://tools.example.com/mcp",
  "label": "Internal tools",
  "headers": { "X-Api-Key": "sk-tools-xxxxx" }
}]
```

With `headers` present, `discover` defaults to `false`, so users see no "Connect" button.